**Q: I ran `/ship` in Claude Code in my terminal a while ago and the session has gone quiet. Is Claude still looking after my pull request, or did it give up?**

Type `/tasks` at the Claude Code prompt. The ongoing work that Claude does on a pull request after `/ship` finishes its review, or after you type `/steward`, is called a watch. A running watch shows up in the `/tasks` list as a scheduled task whose name starts with `/steward --tend`.

Timing matters for this check: the entry appears once the review is done and while Claude is idle, so look when Claude isn't in the middle of a turn. If you suspect the watch is over, scroll back through the session for a line that starts `Stopped watching`.